**What happens to requests for papers in Clinical Trial Forecast**

When a helper agent in the Clinical Trial Forecast skill (anthropics/life-sciences repository) makes a request for a paper, that request is not forwarded to any person or service. It surfaces at the end, because the run's closing note lists the requests that were made. To record one, the helper follows the skill's prompts, which direct it to the field named `paper_requests`.